An active CA (certificate authority) that you already created for "Your own server certificate" should be reused on later installs of the same Claude Enterprise MCP tunnel. The tunnel has two places for CAs, and a new CA would take one of them. Use the existing `ca.crt`, and skip step 1 (create the CA) and step 3 (add the CA to the tunnel). The other steps remain: issue the server certificate, check it, and give it to the proxy.